A hard limit of 60 words decides whether a product description passes in a furniture store's tests of its Claude-based copywriter. A 61-word description with every dimension and material fails. A 30-word one that omits the size passes. The merchandiser's actual wish was brevity that doesn't sacrifice needed details.

That wish is a tradeoff, of the same kind as "shorter is better, but not at the cost of completeness." When a criterion in an eval for a Claude app expresses a tradeoff, a continuous measure that the eval can report is preferable to a hard pass/fail cutoff. A threshold can always be applied later, while a binary grade throws away the shape of the tradeoff.

So the developer records each description's word count and the share of required details it includes. With those numbers for every case, the merchandiser can see where shortening starts to drop details.